**Q: Zoom Video SDK callbacks are silent in my Windows build and I don't know where to begin. What should I check?**

The Zoom plugin for Claude gives a diagnostic checklist with five checks:

1. A message loop exists. Look for `PeekMessage` or `GetMessage`, on the same thread that calls `joinSession()`.
2. The loop is running. Add `std::cout << "Processing messages..." << std::endl;` to it, and the line should print continuously.
3. The delegate, the object holding your callbacks, is registered with `sdk->addListener(delegate)` before `joinSession()`.
4. All delegate methods are implemented. Missing pure virtual methods cause a compile error, and a wrong signature means the callback is not called.
5. The SDK is initialized. Check the return value of `initialize()`.